**Q: I skipped the SSL policy flag on the HTTPS listener for Claude apps gateway, figuring the AWS default is already modern TLS only. Fine?**

That default is older than you expect. Omitting `--ssl-policy` falls back to the legacy `ELBSecurityPolicy-2016-08`, which still accepts TLS 1.0/1.1. The worked AWS example for Claude apps gateway (customer-managed, not a supported production deployment) pins a modern TLS floor with `ELBSecurityPolicy-TLS13-1-2-2021-06` on the port 443 listener of the internal Application Load Balancer, using your ACM certificate:

```bash
aws elbv2 create-listener --load-balancer-arn "$ALB_ARN" \
  --protocol HTTPS --port 443 \
  --ssl-policy ELBSecurityPolicy-TLS13-1-2-2021-06 \
  --certificates CertificateArn=<your-acm-certificate-arn> \
  --default-actions Type=forward,TargetGroupArn="$TG_ARN"
```

`$ALB_ARN` is the load balancer's ARN, and `$TG_ARN` is the target group that holds the gateway tasks.